**Why are files from an earlier session still in the checkout?**

*I thought the hard reset before each session gave a clean tree, but a scratch file Claude created yesterday is still sitting in the repo.*

The reset doesn't clear untracked files. On a Claude Code self-hosted runner (public beta on Team and Enterprise plans) at `--capacity 1`, the runner fetches the requested ref, detaches `HEAD` and resets hard. When it keeps the clone between sessions, untracked files from earlier sessions of the locked owner, the owner whose sessions that runner serves, remain in the clone after the reset. So don't treat a reused clone as a clean slate. A fresh container per session, with the clone built into the image, starts warm without reusing a disk.